**I've been asked to draft a runbook for lifting a responder's Claude Enterprise spend cap during incidents. What order do the steps go in?**

Use four steps, and gate the raise on your incident management system.

1. Read the member's current cap with `GET /v1/organizations/spend_limits/effective` and record it for the rollback.
2. Raise the cap with `POST /v1/organizations/spend_limits`.
3. If the responder needs broader access, add them to a pre-provisioned incident-responders group whose custom role grants it.
4. When the incident system marks the incident closed, undo both changes. Restore the recorded limit, or delete the override if the member had none, and remove them from the group.

The spend limit calls belong to the Spend Limits API, which is for Claude Enterprise organizations only and takes an Enterprise Admin API key: `read:spend_limits` for GET, `write:spend_limits` for POST and DELETE.